`adspirer-analytics-product-help` is the skill in the Adspirer Marketing Analytics plugin for Claude that answers questions about Adspirer Marketing Analytics itself. Its topics include supported platforms, pricing, plans, usage quota, connections and troubleshooting. The answers are drawn from current documentation. Adspirer makes the plugin, which is listed in the Claude marketplace.